Hypothetical future requirements, premature abstractions and half-finished implementations are all things a developer can tell Claude Fable 5 to stay away from. The same instruction can say that fixing a bug calls for no cleanup of nearby code, that a one-time operation usually does fine without a helper, and that the goal is the simplest solution that works well. Extra features and refactors beyond the task are excluded too. Together these lines form the prompt for preventing unrequested tidying or refactoring at higher effort settings.